**`--features opentelemetry-0_33` and the crates that go with it**

The flag `--features opentelemetry-0_33` enables a versioned Cargo feature when adding the Anthropic Rust SDK for OpenTelemetry tracing. The `0_33` part fixes which version of the OpenTelemetry crates is required. An application that doesn't use the OpenTelemetry SDK yet therefore runs a second command, with all three crates at `@0.33`:

```bash
cargo add anthropic --features opentelemetry-0_33
cargo add opentelemetry@0.33 opentelemetry_sdk@0.33 opentelemetry-stdout@0.33
```